Yuki is building an internal dashboard that edits her company's Claude span export, and she needs to know what can be displayed after someone saves a change.

A successful call to the Claude API's Update a Telemetry Destination endpoint, `POST /v1/organizations/telemetry_destinations/{destination_id}`, returns the destination, meaning the OpenTelemetry endpoint and its settings. The example 200 response contains `id`, `type` (`"telemetry_destination"`), `created_at`, `updated_at`, `display_name`, `endpoint_url`, `header_names`, `state` and `workspaces`, plus two nested objects. The `traces` object holds `content_mode`, `enabled`, `endpoint_url` and `max_content_bytes`. The `delivery_health` object looks like this:

```json
"delivery_health": {
  "traces": {
    "last_error": "last_error",
    "last_error_at": "2019-12-27T18:11:19.117Z",
    "last_success_at": "2019-12-27T18:11:19.117Z"
  }
}
```

Yuki's dashboard can show a health panel from those three fields. For headers, the example response gives a list of names in `header_names` and no values.